A support team that uses Claude to route tickets may want better results on the unusual ones, the tickets that fall outside typical patterns. One way to improve routing performance is to show Claude examples of such edge cases. The Claude documentation serving as the knowledge base for the July 2, 2024 Claude Cookbook guide on retrieval augmented generation (RAG) made this point about ticket routing.